**Porting a prototype from Managed Agents to plain Messages API calls. Does prompt caching come along automatically?**

No, you have to request it. Prompt caching, which lets Claude resume from a previously processed prompt prefix to cut cost and latency, is always on in Managed Agents (where it is in Beta). The Messages API is opt-in: you add `cache_control`, either once at the top level of the request or on individual content blocks. The top-level form looks like this in the Python SDK:

```python
client = anthropic.Anthropic()

response = client.messages.create(
    model="claude-opus-5-6",
    max_tokens=1024,
    cache_control={"type": "ephemeral"},
    system="You review chess games and explain each turning point.",
    messages=[
        {
            "role": "user",
            "content": "Explain why controlling the center matters.",
        }
    ],
)
```

Top-level placement is called automatic caching. Block-level placement creates explicit cache breakpoints, which give finer control over what gets cached.